Midway through a chat in a forensic science tutoring app, one question is declined and a second model answers it. The developer notices that the student's next few messages come from the second model too and suspects a bug in the session code.

The cause is sticky routing, part of server-side fallback, the beta Messages API feature that reruns a refused request on a fallback model. For about 1 hour, later requests in that conversation can go straight to the fallback model. This skips an attempt on the requested model that would probably be declined.

Nothing needs fixing. To continue the conversation, the app sends the assistant turn back with its `fallback` block in place, and it keeps `fallbacks` and the `server-side-fallback-2026-07-01` beta on later requests. The response's `model` field shows which model answered each one.